**Timeline of a progress widget in the `build-mcp-app` skill**

The progress template in the `build-mcp-app` skill (`mcp-server-dev` plugin, anthropics/claude-plugins-official) is an MCP app widget for long-running jobs. Its life runs through four stages.

**Server startup, or build time.** The ext-apps bundle, the inlined client code that exposes `globalThis.ExtApps`, is prepared once. The skill's widget-templates reference advises reusing that one `bundle` string for every widget template, the progress widget included.

**Widget load.** The page shows the label "Starting…" and an empty bar. Its `<script type="module">` performs the steps common to the skill's templates: it reads `App` from `globalThis.ExtApps`, creates an instance, installs the result handler and then connects.

```javascript
const { App } = globalThis.ExtApps;
(async () => {
  const app = new App({ name: "Progress", version: "1.0.0" }, {});
  const label = document.getElementById("label");
  const fill = document.getElementById("fill");

  app.ontoolresult = ({ content }) => {
    const state = JSON.parse(content[0].text);
    if (state.progress !== undefined) {
      label.textContent = state.message ?? `${state.progress}/${state.total}`;
      fill.style.width = `${(state.progress / state.total) * 100}%`;
    }
    if (state.done) {
      label.textContent = "Complete";
      fill.style.width = "100%";
    }
  };

  await app.connect();
})();
```

**While the job runs.** The MCP server emits progress by calling `extra.sendNotification({ method: "notifications/progress", ... })`. If the server streams intermediate updates, they reach the widget through `app.ontoolresult`. A state with `progress` of 3 and `total` of 4 sets the bar to 75%, and with no `message` field the label reads `3/4`.

**Completion.** The tool result fires when the job finishes and is handled by the same function. A state with `done` set changes the label to "Complete" and widens the bar to 100%.